**Lab exercise: filtering versus ranking Claude usage in Python**

This exercise runs two queries against the usage endpoint of the Usage and Cost Analytics API. The API is in beta, and the Python SDK sends the required `anthropic-beta` and `anthropic-version` headers. It assumes a Claude Console organization, since the API key dimension applies only there.

**Preparation.** Filters take IDs. Collect a `wrkspc_...` value from the List Workspaces endpoint and an `apikey_...` value from List API Keys, or read both in the Claude Console.

**Part 1: narrow, then split.** Restrict a week to one workspace and one key, and group by service tier.

```python
import anthropic

client = anthropic.Anthropic()
usage = client.beta.organization.analytics.usage

for row in usage.list(
    starting_at="2026-09-01T00:00:00Z",
    ending_at="2026-09-08T00:00:00Z",
    workspace_ids=["wrkspc_01JwQvzr7rXLA5AGx3HKfFUJ"],
    api_key_ids=["apikey_01Rj2N8SVvo6BePZj99NhmiT"],
    group_by=["service_tier"],
):
    print(row.group.service_tier, row.usage.total_tokens)
```

No time bucket is set, so expect a single row for each tier that spans the entire week.

**Part 2: widen, then rank.** Remove the filters, extend the range to a month, and group by `actor`, the identity a request is attributed to. This reveals the users, service accounts, and API keys with the highest request counts.

```python
rows = usage.list(
    starting_at="2026-09-01T00:00:00Z",
    ending_at="2026-10-01T00:00:00Z",
    group_by=["actor"],
    order_by="requests",
    limit=25,
)

for rank, row in enumerate(rows, start=1):
    print(rank, row.group.actor, row.usage.requests)
    if rank == 25:
        break
```

The `break` matters because iteration pulls further pages automatically, and `limit` only sizes each page. A row whose `actor` is null holds usage that could not be attributed to any identity.